A technical writer drafts everything in Markdown, but her team reads its written material inside Zoom. She would like Claude to create those documents there and fetch existing ones for her.

The Zoom Plugin for Claude, a partner-built plugin in Anthropic's knowledge-work-plugins repository, includes a connector for this called `zoom-docs-mcp`. It is an MCP server, a Zoom-hosted service offering Claude live tools, and it handles Zoom Docs creation, retrieval, and Markdown-based document workflows. Its endpoint is `https://mcp.zoom.us/mcp/docs/streamable`. The host is `mcp.zoom.us`, whereas the plugin's other two connectors use `mcp-us.zoom.us`.

To turn it on, she exports its bearer token:

```bash
export ZOOM_DOCS_MCP_ACCESS_TOKEN="your_zoom_docs_mcp_access_token"
```

Then she restarts Claude Code or re-enables the plugin, since the server only picks up a newly set token when it restarts.